Sealed Safety Data, which Enterprise Frontier Safeguards (EFS, in beta) writes to a customer-owned Amazon S3 bucket, has no fallback destination when that bucket fails. Anthropic retries the failed writes, but only for a limited time. It doesn't redirect the data to Anthropic-managed storage, so the way to avoid losing it is to get the bucket accepting writes again quickly.